The SDK Secret is the Zoom credential used to generate the signature for a Zoom Meeting SDK join. The Meeting SDK 5-Minute Preflight Runbook, in the partner-built Zoom plugin of Anthropic's knowledge-work-plugins repository, sets two rules for it under "Confirm Signature Path." The signature should be generated on the server with the SDK Secret, and the SDK Secret must never be exposed in browser code.